`Resources.Add`, reached through `client.Beta.Sessions` in the Anthropic Go SDK, puts an uploaded file on a Claude Managed Agents (beta) session that is already open. It takes a context, the session ID and an `anthropic.BetaSessionResourceAddParams` whose `BetaManagedAgentsFileResourceParams` field names the file by `FileID`. Two values come back: the new resource and an error.

```go
resource, err := client.Beta.Sessions.Resources.Add(ctx, session.ID, anthropic.BetaSessionResourceAddParams{
    BetaManagedAgentsFileResourceParams: anthropic.BetaManagedAgentsFileResourceParams{
        FileID: file.ID,
    },
})
if err != nil {
    panic(err)
}
fmt.Println(resource.ID)
```